**I called the delete endpoint for an Artifact in Anthropic's Compliance API and got a 200 back. So the content is already gone at that moment?**

Not necessarily. For Delete Code Artifact, `DELETE /v1/compliance/apps/code/artifacts/{artifact_id}`, a 200 response tells you two things: the deletion has been initiated, and the Artifact is claimed. Removal of the content completes asynchronously, so the status code does not confirm that this step has finished. The asynchronous timing doesn't make the call reversible. Deleting a Code Artifact permanently removes it and all its versions, and the operation cannot be undone.